`references/currency-watch.md`, titled "AI Governance Currency Watch", is a reference file in the AI Governance plugin (`ai-governance-legal`) in Anthropic's GitHub repository anthropics/claude-for-legal. It was last verified on 2026-05-10. The file lists the areas of AI law most likely to have moved, grouped into US state AI laws, EU AI Act implementation and US federal developments. Its premise is that "AI law moves faster than model training data," so an effective date, threshold or obligation should be checked against a current source before anyone relies on it.